**`http.<url>.sslCAInfo` for a marketplace host**

Setting `http.<url>.sslCAInfo` in git's system-level configuration, to a certificate file that lists the host's certificate authority, lets a git plugin marketplace host keep its certificate when Claude Desktop on 3P distrusts that authority. The problem arises where Claude Desktop gives git a copy of its certificate file without the distrusted authorities: if the host's certificate leads only to one of them, the marketplace can stop syncing, while installed plugins stay. The alternative fix is a certificate for the host from another authority.